**Q: I work in private equity. If I ask Claude, connected to Databricks, which portfolio companies are ready for exit, what might it actually do?**

Claude Academy's illustrative private equity scenario gives one possible sequence:

1. Use Genie, Databricks's plain-English-to-SQL interface, to identify companies held more than 3 years and retrieve their latest financials.
2. Call the Unity Catalog function `calculate_normalized_ebitda()` for each company to apply private equity adjustments.
3. Run `compute_portfolio_irr()` to calculate IRR and MOIC for each company.
4. Use Genie to query market comparables, and apply sector multiples to normalized EBITDA for valuation ranges.

Both functions are the example firm's own Unity Catalog functions, so your workspace would need functions your organization has created. These are steps Claude might take, not a fixed procedure.